**Claude Code lights up the word "ultracode" whenever I type it, but I only want to search for that string. How do I stop it from launching a workflow?**

The highlight means that Claude Code read `ultracode` as the keyword requesting a dynamic workflow, a script that orchestrates many subagents. To avoid it in one prompt, wrap the word in backticks as you type:

```text
find every file that mentions `ultracode`
```

If the word is already highlighted in your terminal, press Backspace right after it, or press `Alt+W`. On macOS the key is `Option+W`, with Option as Meta. To disable the keyword for all prompts, open `/config` and turn off **Ultracode keyword trigger**.